Has any version of this plugin ever been scanned as `pass` or `warn`? That question decides the next move when your own time limit for rechecking, 1 hour for example, runs out. A yes means leaving it and trying again later, while a no means getting a new content scan at that point. The rule applies in the Claude Plugins API to a version that keeps reading `scan_unavailable`.